**`unauthorized_client` after a service account change**

`unauthorized_client` on a Linked billing token refresh often points to a cause you can fix before resending, but one cause is different. In the Claude Platform OAuth beta, the operator service account is the account that can bill your linked customers and manage user profiles. If you changed or archived it, every refresh of a working customer token gets `unauthorized_client` from `auth.claude.com`, and sending the refresh again can't help.